A QA engineer tests Model Context Protocol (MCP) servers all day, sometimes in a browser and sometimes from a terminal. He has written small scripts of his own to poke at servers, and he wants to follow whoever is building the next inspection tool for the project.

That effort is the MCP Inspector V2 working group. It focuses on a new web-based MCP inspector with a shared core across three interfaces: Web, CLI, and TUI. The shared core across those interfaces is what makes the group relevant to someone who moves between browser and terminal. Cliff Hall, Ola Hungerford, and Bob Dickinson lead the group, and the Discord channel to look for is `#inspector-v2-wg`.